The datetime agent in Claude Academy's course on Claude with Google Cloud's Vertex AI shows Claude calling only the tools that each request needs:

- "What's the time?" uses `get_current_datetime` alone.
- "What day of the week is it in 11 days?" uses `get_current_datetime`, then `add_duration_to_datetime`.
- "Set a reminder to go to the gym next Wednesday" uses all three tools in sequence: `get_current_datetime`, `add_duration_to_datetime`, then `set_reminder`.
- A reminder for March 21, 2030 at 8AM uses only `set_reminder`.